**Q: I assume an earnings update from the earnings-analysis skill includes the full three financial statements, like any institutional report?**

It doesn't. The `earnings-analysis` skill in Anthropic's `anthropics/financial-services` repository leaves out the full P&L, cash flow statement and balance sheet, and shows just key metrics. Tables are limited to 1-3, and the skill describes them as summary only, not comprehensive. It also tells Claude to assume the reader has already seen the initiation report, which the skill treats as a prerequisite: a company that is not yet covered needs an initiation before it gets an earnings update.